**I'm in marketing and not technical at all. If I use the create-cowork-plugin skill, I assume Claude will be talking to me about folders and schemas the whole time. Am I right to dread that?**

No, the skill asks for the opposite. Anthropic's create-cowork-plugin skill, which walks people through building a plugin for Claude Cowork, instructs Claude to keep all user-facing conversation in plain, nontechnical language and to frame everything in terms of what the plugin will do. Implementation details, such as file paths, directory structures or schema fields, are not supposed to be exposed unless you ask for them. If you do become curious about how the files are laid out, asking is the condition under which those details can come up.